`access_type` is a user profile field that the Claude Console can't set. It is spelled `accessType` in the Java and PHP SDKs and `AccessType` in the C# and Go SDKs. The limitation matters during Enterprise Frontier Safeguards (EFS) onboarding: when the customer buys API access from the platform, the platform has to create that customer's user profile with the API.